Spent twenty minutes scrolling autocomplete on `BetaClearToolUses20250919Edit`'s builder, looking for a method where I just pass a number of input tokens. Am I blind?

No, a shortcut like `.inputTokensTrigger(N)` doesn't exist on a context editing edit builder in the Anthropic Java SDK. The trigger is its own object. Build a `BetaInputTokensTrigger` separately, then pass that object to the edit's builder.

The edit then belongs to the config that you set with `.contextManagement(BetaContextManagementConfig.builder()...)`. For the exact setter names, run `javap` on both the edit class and the trigger class. Context editing in the Claude API is a beta feature, so the finished request is sent with `client.beta().messages()`.